**Q: Our tenant name is misspelled on the first screen of the Claude for Government setup wizard. I figured I'd carry on and rename it later in the portal. Any problem with that?**

Yes: the tenant name cannot be changed from the portal. Contact Anthropic before you go any further in the tenant setup wizard.

That first screen is the Welcome step. It is a read-only summary of what Anthropic has already set up for your Claude for Government tenant, so it has no fields to edit. The same advice applies to any other detail on it that looks wrong: raise it with Anthropic first, then continue with setup.